**Q: We run the Claude Enterprise MCP tunnel stack under Docker Compose on three hosts, using our own CA. Each host renews its own certificate, right?**

Only the first host renews. With a setup token or your own certificate authority (CA), the first Docker Compose host renews the server certificate on the daily schedule from setup. You must copy each new certificate to the hosts that you added, which means the other two in your case.

Read the expiry date on every host, from the install's deployment directory:

```bash
sudo openssl x509 -in data/tls.crt -noout -enddate
```

Running it on all three hosts shows whether the added ones hold the current certificate. While renewal works, the date stays about 30 days away or more.